**Q: Did Tabnine just pick Claude without looking at rival models?**

It did not. Tabnine, an AI coding assistant, evaluated competitors, and afterwards it found that Claude delivered superior performance in real-world developer scenarios. That conclusion is Tabnine's own, as reported in Anthropic's case study on the company. The model named in the evaluation was Claude 3.5 Sonnet, whose code explanations and code completion accuracy impressed the team, according to Brandon Jung, Tabnine's VP of Ecosystem. Performance was not the only consideration, since the case study says that Claude's security posture was what sealed the deal.